`tls.cert_file` is the proxy config field that points to the server certificate in a Claude Platform MCP tunnel deployment (research preview). The proxy polls that file and reloads it automatically, so renewal needs no restart in either the programmatic or the manual flow. Watching the expiry date and renewing in time remains your job as the operator.

```yaml
tls:
  cert_file: /data/tls.crt
  key_file: /data/tls.key
```